A lawyer who types "deal update" or asks "what's the state of diligence" is making one of the requests that Anthropic's corporate-legal plugin, published in anthropics/claude-for-legal, assigns to a specific skill. Saying "brief the deal team" or "summarize findings for [audience]" points to the same place, as does reaching the next date on the regular briefing cadence. In each case the skill intended to handle it is deal-team-summary, which turns diligence findings into a briefing.